**Q: What goes in the request body to switch on multiagent workflows for a new Managed Agents agent?**

Add a top-level `multiagent` object to the Create Agent body. Anthropic's example request to `POST /v1/agents` (Claude API, Managed Agents beta) writes it like this:

```json
"multiagent": {
  "type": "multiagent_20261001",
  "workflows": {
    "type": "enabled"
  }
}
```

Two `type` fields appear here, and they hold different values. The outer one is `multiagent_20261001`. The inner one belongs to `workflows`, which is an object and not a boolean, and the value `enabled` turns the workflows on. Place `multiagent` next to `model`, `name`, `system` and `tools`, and include the required `anthropic-beta: managed-agents-2026-04-01` header.